**Q: Can Claude just guess a URL and fetch it? I was hoping it could work out a likely address by itself and pull the page.**

No. The web fetch tool on Claude Platform cannot fetch a URL that appears only in Claude's own output. This rule exists to minimize data exfiltration risk. A URL becomes fetchable once it has previously appeared in the conversation through one of these:

* a user message
* a client-side tool result
* a previous web search or web fetch result

So if you want a particular page read, put its URL in the user message, or let it reach the conversation through one of those result types.